# Worked example: an in-house counsel finishes the ip-legal interview

Suppose an in-house lawyer who handles trademarks, patents and open source is going through the cold-start interview of the ip-legal plugin from Anthropic's claude-for-legal repository. She has already shared her portfolio list and OSS (open-source software) policy in Part 3.

In Part 5, Escalation, the skill has Claude put three scenarios to her and ask, for each, who receives the memo and who makes the call.

- For a clearance conflict, a meaningful hit on a proposed mark, she names who chooses among filing, changing the mark, and clearing it with a consent agreement.
- For an FTO (freedom-to-operate) blocker, a patent the product plausibly reads on, Claude asks whether engineering, product or the GC (general counsel) decides. She answers the GC.
- For OSS copyleft, a GPL-family dependency in a product her company distributes, she names who picks among removing it, open-sourcing the product, and re-architecting.

Because she practices trademark, the optional brand protection questions follow. She lists two marks as watched. Under the skill's rule, those two get active monitoring through infringement triage and the portfolio renewal watcher, and her remaining marks wait for reactive review.

Before writing anything, Claude is instructed to re-read her portfolio list and OSS policy rather than work from its memory of the earlier conversation. The profile should keep her phrasing where it can, since the skill treats it as a document about her practice that she will read and edit, not as a config file.